Mei supports a lab of shared machines. On one of them, which runs a Claude Code release older than v2.1.214, `claude doctor` and `claude update` freeze. She suspects that a setup script created a folder where a shell startup file belongs, but she doesn't know which one.

On those versions, a directory at any shell configuration path that the two commands scan causes the hang. One command shows the type of each candidate:

```bash
ls -ld ~/.zshrc ~/.bashrc ~/.bash_profile ~/.bash_login ~/.profile ~/.config/fish/config.fish
```

Mei reads the first character of each line. A line that begins with `d` identifies a directory, and that path is the one to deal with. Lines that say `No such file or directory` can be ignored, because an absent path isn't the cause. Once she finds the directory, she can move it aside, or rerun the install script to reach v2.1.214 or later.